**Claude Fable 5.1 is a Fable model, so it can keep advising, right?**

*Today our Claude Opus 5 executor consults Claude Fable 5.1 through the advisor tool. I expect that pairing to fit even better once the executor is Claude Fable 5.2.*

Being in the same family doesn't qualify it. With the advisor tool, which is in beta, a Claude Opus 5 executor works with several advisors, and Claude Fable 5.1 and Claude Opus 5 are both on that list. A Claude Fable 5.2 executor has a list of just two: Claude Fable 5.2 and Claude Mythos 5.2.

So neither Claude Fable 5.1 nor Claude Opus 5 can stay on as advisor, and leaving either in place produces a 400 error. Point the advisor's `model` at `claude-fable-5-2` or `claude-mythos-5-2`.